**In the Zoom Video SDK on Windows, kicking someone or making them host is done through a helper that takes the user as an argument. Is that accurate?**

Yes. Both actions belong to the user helper on the root SDK object: `removeUser(user)` kicks a participant and `makeHost(user)` makes one the host. The user objects themselves come from the session info, where `getMyself()` returns the local user and `getRemoteUsers()` returns the other participants. The singleton hierarchy guide in the partner-built Zoom plugin (anthropics/knowledge-work-plugins) lists the four paths as follows:

```cpp
sdk->getUserHelper()->removeUser(user);
sdk->getUserHelper()->makeHost(user);
sdk->getSessionInfo()->getMyself();
sdk->getSessionInfo()->getRemoteUsers();
```